**When exactly does SubagentStart fire in Claude Code? Only at creation?**

No, creation is one of three triggers. The `SubagentStart` hook runs when Claude spawns a subagent with the Agent tool. It runs again when Claude resumes a subagent. It also runs each time an in-process agent team teammate handles a new message. Your handler can therefore be called several times for the same agent, so a script that counts `SubagentStart` events isn't counting distinct subagents. If you need to tell them apart, the hook's input includes `agent_id`, the subagent's unique identifier.